**Q: There's a login in my Claude for Government session list that I don't think is mine. What should I do?**

Sign it out right away from the **Sessions** tab in the web portal, using **Sign out** on its row. If you want to be certain you have cleared everything, select **Sign out *N* other sessions** below the list, which ends every session except the one you are using. Then check the list again. If an unrecognized session reappears after that, or anything else about the list looks wrong, report it to your organization's administrator so they can investigate through your agency's identity system.